# 24 hours to finish, 29 days to download

Twenty-nine days after creation, not after completion, is when the output of a batched Claude job stops being downloadable. The batch stays visible after that date, without retrievable results. A much shorter deadline applies earlier on: processing that has not completed within 24 hours causes the batch to expire. Both deadlines apply to every Message Batch submitted through the Message Batches API on Claude Platform.